**Is `always_ask` the same as switching a tool off?**

*If nobody ever approves the calls, setting `always_ask` is basically disabling the tool, right? Seems simpler than learning another setting.*

The two do different jobs in Claude Managed Agents (beta). A permission policy controls when an enabled tool runs. Under `always_ask` the tool stays enabled, and each call to it waits for your approval, so with nobody approving you get waiting calls instead of an absent tool.

Disabling a tool removes it from the agent entirely. None of the three policies, `auto`, `always_ask`, or `always_allow`, does that. If the agent should never have the tool, disable it. Use a permission policy when the agent should keep the tool and you want to control which of its calls run.